**Choosing columns for a safety triage table**

An engineer at an online marketplace uses Claude to polish seller descriptions. She keeps a hand-made spreadsheet of safety matters raised by Anthropic and wants to know which columns she can fill from the records she receives.

In Enterprise Frontier Safeguards (EFS, in beta), each such record is a Safety Case, one part of Safety Correspondence along with Safety Notices and Safety Case Responses. A Safety Case holds identifiers and details such as:

- status
- timestamps
- policy categories
- any enforcement action taken
- references to the related Transcripts

These give her columns for sorting by state, time and policy area, and for seeing whether action was taken. The prompt and response text is never in the case. To read it, her reviewers follow the references to the Transcripts, which are the readable copies of prompts and responses.